**Do I need validation after cited field extraction?**

*Code review flagged my function. It asks `claude-opus-5-6` for one "field: value" line per field with Claude API citations enabled, parses the lines, and saves them. I thought the citations feature guaranteed its results.*

The reviewer is right. The guarantee is that returned citations point to valid locations in your documents. The API makes no promise that every requested field gets a value, or that every value gets a citation. Test both conditions before saving. In Python, where `parsed` maps each field name to a value and its citation list:

```python
for name in fields:
    value, cites = parsed.get(name, ("", []))
    if not value or not cites:
        raise ValueError(f"{name}: missing value or citation")
```

How to handle a failing field is up to your application.